A network administrator renewed the company's private root certificate authority (CA) and bridged the old and new roots with a cross-certificate. After a Claude Desktop update, Mac and Linux users get certificate errors in Chat and Cowork when requests go through the company gateway.

In third-party (3P) deployments, Claude Desktop v4.23118.0 (2026-11-05) changed Chat and Cowork on macOS and Linux to ignore cross-certificates between old and renewed private root CAs. If the issuing CA of a gateway or proxy names one by serial number, requests can fail with a certificate error. The fix has two steps. First, she puts three certificates in the certificate store: the old root, the renewed root and that issuing CA. Then she restarts Claude.